In Anthropic's anthropics/financial-services repository, the `nav-tieout` skill of the statement-auditor plugin assigns a distinct role to each of its two inputs. Its instructions state: "The generated statement is the thing under test. The NAV pack is the source of truth." The statement here is the one produced for a limited partner (LP), and the NAV pack is the fund's net asset value pack for the period. Claude therefore checks the statement against the pack.